An Admin API key isn't tied to any device, so it can't reach the tags of a claude.ai project that is protected with trusted devices. Such a project belongs to the new projects experience and can be used only on a device registered as trusted. A request to the beta project tag endpoints for its tags returns a `404` error, identical to the one for a deleted project. The tags aren't removed: the protected project keeps them.